`input_examples` attaches sample input objects to a tool definition so that Claude can see how the tool is called. The Claude API makes it available on user-defined tools and on Anthropic-schema client tools, where Anthropic defines the schema and your application runs the call (the text editor and memory tools are examples). Three exclusions apply among client tools: `computer_toolset_20260801`, `browser_toolset_20260801` and the wait tool (`wait_20261101`). Server tools, which run on Anthropic's infrastructure, don't accept `input_examples` at all.